**Choosing a sample app by the framework you already use**

Your existing front-end stack can decide which Claude Managed Agents (beta) sample to run first. Teams on CopilotKit can try the personal finance assistant, which uses AG-UI, in `managed-agents/copilot-kit-ag-ui`. For assistant-ui there is the spreadsheet analyst in `managed-agents/assistant-ui`. Anyone working with Vercel's Chat SDK will find a research analyst in `managed-agents/chat-sdk`. All three are full applications that run as they are, and they share one GitHub repository, `anthropics/claude-quickstarts`.